**Upgrade guide: giving a mouse-only driver a keyboard (Python)**

Suppose `MyDesktop`, a driver for the beta computer toolset in the Claude Python SDK, has so far implemented only screenshots and clicks. A driver is the class that operates the desktop on Claude's behalf. It was constructed without a `confirm` approval callable, which means that every call has run unapproved, each click included, because the SDK doesn't ask anyone on its own.

**1. Expect the new tools to be live.** Each computer tool that a driver implements is on by default.

**2. Supply `confirm`.** Implementing any of `type`, `key`, or `hold_key` makes the callable mandatory. The constructor raises a configuration error without it, except when `configs` turns those tools off. In this version, `ask_user()` is your own prompt function and `display` is your desktop wrapper:

```python
from anthropic.tools.computer import BetaComputerConfirmContext

KEYBOARD = {"type", "key", "hold_key"}
ASK_FIRST = KEYBOARD


def confirm(context: BetaComputerConfirmContext) -> bool:
    if context.member not in ASK_FIRST:
        return True
    return ask_user(f'Allow the "{context.member}" tool?')


desktop = MyDesktop(display, confirm=confirm)
```

Tools outside `ASK_FIRST` are approved automatically, including ones you implement later.

**3. Look for terminals, run dialogs, and launchers.** With one of them focused, the keyboard tools run whatever Claude types, and clicking can launch a program. Remove them. If the task depends on one, restrict what a command can reach by isolating the desktop, and gate clicks too with `ASK_FIRST = KEYBOARD | CLICKS`, where `CLICKS` is the set of `left_click`, `right_click`, `middle_click`, `double_click`, `triple_click`, `left_click_drag`, `left_mouse_down`, and `left_mouse_up`.

**4. Keep return values small.** A keyboard tool, like a click tool, returns nothing or one line of text. Claude gets a short confirmation first (a click produces `Clicked.`), and a returned line comes after it as its own text block.